**Where chat, project and session endpoints live in the Compliance API**

To reach chats, chat files, files that Claude generated, projects and their documents, artifacts, local and remote sessions, or Code Artifacts through Anthropic's Compliance API, a caller uses paths that all begin the same way. A few examples show the pattern:

```
GET /v1/compliance/apps/chats
GET /v1/compliance/apps/projects
GET /v1/compliance/apps/sessions/local
GET /v1/compliance/apps/code/artifacts
```

The common prefix is `/v1/compliance/apps`, and the group of endpoints beneath it is named Apps.